An organization can send a correctly formed Claude API delete request, complete with the `anthropic-beta: webhooks-2026-10-07` header, and still receive `404` from `DELETE /v1/organizations/webhooks/{webhook_endpoint_id}`. That is what happens while the feature is still off for that organization. Access is granted one organization at a time, and Anthropic is the party that switches it on. The feature in question is organization webhook endpoints, which is in beta, and the method is Delete Organization Webhook Endpoint.